**I'm writing an allowlist for our router. Which Opus and Sonnet model IDs accept the `compact_20260112` edit?**

Threshold compaction, the beta feature that summarizes older context automatically at a token threshold (header `compact-2026-01-12`), supports six Opus models and four Sonnet models.

Opus: `claude-opus-4-6`, `claude-opus-4-7`, `claude-opus-4-8`, `claude-opus-5`, `claude-opus-5-5` and `claude-opus-5-6`.

Sonnet: `claude-sonnet-4-6`, `claude-sonnet-5`, `claude-sonnet-5-5` and `claude-sonnet-5-6`.

Some Haiku, Fable and Mythos models are supported as well. If your router sets output limits per model, note that `max_tokens` also caps the compaction summary. Claude Opus 5.6 writes long summaries and needs at least 16,000, or at least 64,000 with streaming at the `xhigh` or `max` effort level.